Custom spinner tips in Claude Code look like the built-in ones at first, because both are prefixed with `Tip`. To mark yours as, say, `Acme tip: ...`, choose a different prefix of at most 40 characters. It appears before tips that come from user, `--settings` and managed settings, while tips defined in project or local settings carry `Tip` regardless. On v2.1.247 or later, you set the prefix with `"label": "Acme tip"` inside `spinnerTipsOverride`, in one of the three sources that honor it.